**Q: Do I have to base64-encode every picture I send to Claude? And which formats work?**

No. In the Claude Messages API (`POST /v1/messages`), an image content block has `type: "image"` and a `source`, and base64 is only one of three source kinds. You can also point to a URL or reference a file by its `file_id`:

```json
{"type": "image", "source": {"type": "base64", "media_type": "image/png", "data": "<base64 data>"}}
```

```json
{"type": "image", "source": {"type": "url", "url": "https://example.com/chart.png"}}
```

```json
{"type": "image", "source": {"type": "file", "file_id": "<file id>"}}
```

The base64 form needs a `media_type`, which must be `image/jpeg`, `image/png`, `image/gif` or `image/webp`. The URL source carries only `type` and `url`, and the file source carries only `type` and `file_id`.